**Comparing Anthropic's two prompt injection evaluations for Claude in Chrome**

When Claude in Chrome became generally available on August 26, 2026, Anthropic reported results from two tests of prompt injection, an attack in which instructions hidden in web content try to turn an AI agent against its user. Two safeguards vary across the results: probes, which scan web content for likely attacks, and a safety classifier, which checks each action against the user's request before it runs.

**The initial evaluation** was first developed when the Claude in Chrome pilot was released. In the Claude Cowork harness, no attack succeeded against Claude Fable 5, Claude Opus 5 or Claude Sonnet 5, even without probes and classifiers. A 0% success rate showed that the test was saturated, and Anthropic retired it.

**The newer evaluation** uses stronger attacks sourced by professional red-teamers.

| Model | Safeguards | Attack success |
|---|---|---|
| Claude Opus 4.5 | none additional | 17.6% |
| Claude Opus 5 | none additional | 3.8% |
| Claude Opus 4.5 | probes (strongest safeguards of November 2025) | 16.7% |
| Claude Sonnet 5 | probes and safety classifier | no successes |
| Claude Opus 5 | probes and safety classifier | no successes |
| Claude Mythos 5 | probes and safety classifier | no successes |
| Claude Fable 5 | probes and safety classifier | 0.3% |

Anthropic stated the 17.6% and 3.8% figures for attacks that reached the model. An attack reaches the model when the model sees it, and some do not, because the actions Claude takes can mean it never encounters the malicious instructions. Opus 4.5's behavior led to fewer attacks reaching it, yet it still had the highest percentage of successful attacks.

Anthropic said it had manually verified that all successful breaks were in low-severity scenarios and that it was working to mitigate them.